`agent.tool_use` events named `write` in a Claude Managed Agents session log (beta) hold the content of files the agent wrote with that tool. Iterate `client.beta.sessions.events.list`, match on `ev.name == "write"` and a `file_path` ending in the file name, then read `ev.input["content"]`. Overwriting the variable on each match keeps the last write, which matters when the agent revised the file. In Python:

```python
BETAS = ["managed-agents-2026-04-01"]
brief = ""
for ev in client.beta.sessions.events.list(session.id, limit=1000, betas=BETAS):
    if (ev.type == "agent.tool_use" and ev.name == "write"
            and ev.input.get("file_path", "").endswith("brief.md")):
        brief = ev.input["content"]
```